**What can the Rust client do with plugin shares?**

*Is there an add or remove call for an organization plugin's shares in the Anthropic Rust SDK, or only a way to look at them?*

Only a way to look. `client.organization().plugins().shares()` has a single method, `list(ShareListParams)`. It sends `GET /v1/organizations/plugins/{plugin_id}/shares`, with `{plugin_id}` identifying the plugin, and awaiting the call returns `Page<PluginShare>`, a page of that plugin's share entries.

The full chain is `client.organization().plugins().shares().list(ShareListParams)`. Because `list` is the one method on `shares()`, this resource of the Anthropic Rust SDK gives you no call to create, change or remove a share, and none to retrieve an individual share by ID.